**FAQ: ServiceAccounts and permissions in the MCP tunnel Helm chart**

These answers cover installs of Anthropic's MCP tunnel chart on Kubernetes with programmatic access. MCP tunnels on Claude Platform are in research preview.

**Which identity talks to Anthropic?**
The setup component does, under its own ServiceAccount in the release namespace. It trades the cluster's projected ServiceAccount token through a Workload Identity Federation rule, retrieves the tunnel token, creates a CA and server certificate, registers the CA with Anthropic, and writes the results to a Kubernetes Secret.

**What does the federation rule contain?**
Register the cluster's OIDC issuer first. For release `mcp-tunnel` in namespace `mcp-tunnel`, the rule's subject is `system:serviceaccount:mcp-tunnel:mcp-tunnel-setup`, its audience is `api.anthropic.com`, and its scope is `workspace:manage_tunnels`.

**Is the setup ServiceAccount always called `mcp-tunnel-setup`?**
No. Its name comes from Helm's `fullname` convention. With a different release name, check it before you create the rule:

```bash
helm template <release> ... | grep -A2 'kind: ServiceAccount'
```

**The certificate-renewal CronJob has a ServiceAccount too. Does it need a rule?**
It doesn't. That daily job runs under a separate ServiceAccount, also named from `fullname`, and renews the server certificate locally as needed. It makes no Tunnels API calls, and the Kubernetes RBAC that the chart grants is all it requires.

**Our tunnel lives outside the organization's default workspace. What changes?**
The Tunnels API authorizes requests by looking at the workspace memberships of the rule's service account, so add that service account to the tunnel's workspace. Then set `api.wif.workspaceId` to the `wrkspc_...` ID in `values.yaml`.